The Mobile app restriction setting in Claude defaults to No restriction, with one exception. Organizations that enable HIPAA for the first time starting December 2, 2026 begin with Block all mobile apps, which also covers mobile browsers that can be detected. Organizations that enabled HIPAA before December 2, 2026 start with No restriction, and applying the HIPAA configuration later doesn't change the setting. Owners, Primary Owners, and users in custom roles with Owner access can change it, and doing so doesn't change which features the organization's BAA covers.